Autosave seemed like a harmless feature for the review form at a pub-trivia question generator. Every few minutes, the form writes the reviewer's half-finished verdict to the bucket location that Anthropic reads, on the assumption that the final version will overwrite it.

That design is risky in Enterprise Frontier Safeguards (beta). The verdict is a response file for a Safety Case, Anthropic's request to investigate a set of messages, and on Amazon S3 it lives at `review-responses/<case_id>.json`. Overwriting works only until Anthropic reads a valid version. The first valid response that it reads is the one that counts: the Safety Case file is rewritten with `status.type` set to `closed`, the case never reopens, and later files are ignored.

A draft that happens to satisfy the validity rules could thus become the team's permanent answer. The form should keep drafts elsewhere and write to `review-responses/` only on final submission.